**Registration or polling trouble behind the self-hosted Agent Proxy**

Some Claude Code runners register or poll through the self-hosted Agent Proxy, and their failures need the same checks as a runner that can't reach the proxy before a session. Verify that the proxy is up and reachable by name and port. Verify that its certificate names the right host on the TLS port, hasn't expired, and that both CAs are trusted. Confirm valid PEM files and a client key that fits its certificate. The log text that signals this case is `refused the connection (no readable reply)` or `on the way through the self-hosted agent proxy at`.